An engineer who says "Try different wall thicknesses" or "run a parameter sweep" to the Claude for Manufacturing plugin wants many versions of one existing CAD model. The plugin first tests whether the chosen parameter really controls the geometry and halts with nothing generated when it does not. When it does, changed parameter values are applied to the model open in Autodesk Fusion, yielding a batch of variants. The plugin's README states that the base is left untouched and that nothing is designed from scratch. The skill that does this is named `design-space-explore`.